Evidence in a change proposal for a Claude-powered app under eval hill-climbing has a fixed form. Each cited trace (the recorded run of one case at one rep) gets a verbatim quote of the relevant lines and its file path. A deep link to that exact rep is appended only if the full viewer built `report.html`.

```
<vN>/traces/<case_id>_rep<k>.json
report.html#tab=transcript&ex=<case_id>&cmp=<vN>&rrep=<k>
```

The first line is the path, and the second is the conditional link.